A drone surveyor pastes long GPS coordinates such as 39.73915127 into the forecast tool that her colleague wrote in Ruby. The National Weather Service (NWS) answers with redirects, and the reply for a location holds a link rather than the forecast.

The `get_forecast` tool in the Model Context Protocol (MCP) weather tutorial, written with the Ruby MCP SDK, deals with both. NWS redirects coordinates with more than 4 decimal places, so the tool rounds them with `%.4f`. It then makes two requests: one to the `/points/{latitude},{longitude}` endpoint to read the forecast URL from `properties.forecast`, and one to that URL.

```ruby
NWS_API_BASE = "https://api.weather.gov"

points_data = make_nws_request(format("%s/points/%.4f,%.4f", NWS_API_BASE, latitude, longitude))
forecast_url = points_data.dig("properties", "forecast") if points_data.is_a?(Hash)
forecast_data = make_nws_request(forecast_url)
```

`make_nws_request` is the tutorial's helper that returns parsed JSON, or `nil` on failure. Between the two requests, the full tool returns an error result if no forecast URL was found.